A developer has added Claude to a Mac invoicing app through Apple's framework. Next she wants to hand-build raw Messages API requests for a back-office script, and she searches the same Swift package for a general client without finding one.

Claude for Foundation Models, which is in beta, deliberately is not a general-purpose Messages API client. Publicly it exposes its conformance as a provider in Apple's Foundation Models framework, together with types that configure that provider and report on it. Examples are `ClaudeLanguageModel`, `ClaudeModel`, `AuthMode`, `ClaudeServerTool` and `ClaudeServerToolActivity`. Her Mac app should keep talking to Claude through `LanguageModelSession`. For the script, which needs direct access to the Messages API, she should write it in another language using one of the Client SDKs.